Among the features of ClaudeForFoundationModels 0.2.0, published on 2026-09-09 in the anthropics/ClaudeForFoundationModels repository, was the attribution of requests to a user profile. It shipped alongside server-side fallbacks and the models `claude-fable-5` and `claude-fable-5-1`. Version 0.2.0 was also a release with a breaking change, which included adopting Xcode 27 beta 5.